**Which version of a helper does the coordinator use?**

Dmitri maintains an agent team that prepares grant summaries for a nonprofit. He set it up on Monday, and on Thursday he plans to rewrite the research helper's instructions. He assumes the lead agent simply tracks whatever the helper's newest instructions are.

That assumption is wrong for Claude Managed Agents (beta, `managed-agents-2026-04-01`). A coordinator, the agent that delegates, names its child agents in a `multiagent` roster:

```python
multiagent={
    "type": "coordinator",
    "agents": [researcher.id, writer.id],
}
```

Agents have versions, and the roster pins each child to the version that is current when the coordinator is created. Dmitri's coordinator is therefore tied to Monday's researcher, and this matters as soon as he updates that child. He can record what gets pinned by printing `researcher.version` from the Python SDK's create response just before he creates the coordinator.